A student learning infrastructure as code has access to a lab organization with many agents. She only wants a handful to look at so she can study their shape, and she isn't sure what happens if she sets no limit at all.

The Anthropic Terraform provider's `anthropic_beta_agents` data source, which returns Claude Managed Agents agents in its `items` list, has an optional Number argument for this. `max_items` is the maximum number of items to fetch:

```hcl
data "anthropic_beta_agents" "sample" {
  max_items = 5
}
```

With no limit, she gets everything: if `max_items` is unset, all items are fetched. A value of 0 behaves the same way. It does not mean "fetch nothing", so she needs a number above zero to cap the results.